**Q: If GitHub shows a project as open source, can I trust that for a license review?**

A: Not according to the `/oss-review` skill in Anthropic's claude-for-legal ip-legal plugin, which says to read the license and not rely on GitHub's "open source" badge. It names SSPL, BUSL, Commons Clause, Elastic License and Confluent Community as non-OSI licenses posing as open source. The skill classes them as source-available licenses that restrict commercial use, competing-service use, or both. Versions need attention as well: when a prior version of a package was permissive and the current one is source-available, the pinned version matters. Both issues are flagged at the top of the review memo.